Nobody on a recruiting platform's team remembers whether the interview-prep coach changes its instructions mid-session. It runs on Claude Opus 5.5, and they'd prefer to find out before candidates hit errors on Claude Fable 5.2.

They can check without moving production traffic. Claude Fable 5.2 gives each request a prefix check and returns a 400 error when thinking blocks are sent back after `system`, `tools`, or earlier messages changed. The test for prefix check failures can be run against the model in use today, Claude Opus 5.5 or Claude Fable 5.1, to locate those edits. Code using the MCP connector without a pinned tool list should also be tested against `claude-fable-5-2`.

Sessions already under way matter too. A conversation started on Claude Fable 5.1 or Claude Opus 5.5 can continue on Claude Fable 5.2, but it can get the 400 error if any of those parts were changed in it.